**Test plan for a Sign in with Claude integration**

These cases exercise rules that a successful demo sign-in never touches. Sign in with Claude is in beta, so its behavior can change.

| # | Setup | Expected result |
|---|---|---|
| 1 | The ID token's `email` claim is `Lee@example.com`, and an account has `lee@example.com`. | The addresses match, with only A to Z lowercased and no built-in case function involved. |
| 2 | The claim is `j.lee+work@example.com`, and an account has `jlee@example.com`. | No match, because dots and `+` suffixes stay. The account is unmodified. |
| 3 | A mobile app's HTTPS redirect URI opens in a browser rather than the app. | The server at that URI throws the code away and redirects to an error page. |
| 4 | A desktop or CLI app uses a local redirect URI, and the CLI runs over SSH. | The callback arrives after the user forwards that URI's port. |
| 5 | A logged-in user submits the form that adds Claude to their account. | The status is 302 or 303. A 307 fails, since it resends the form's contents. |
| 6 | The site's Content Security Policy has a `form-action` directive. | The directive includes `https://auth.claude.com`. |

When an app opens your own login page, that page has to behave as the app's OAuth server, following RFC 8252. Add three cases:

- **Case 7.** The app supplies its own `state` and code challenge, verifies `state` on return, and redeems the code with its verifier.
- **Case 8.** The page hands over nothing but a single-use code, and only by redirecting to a registered URI received on the device. An HTTPS URI that opens in a browser behaves as in case 3.
- **Case 9.** A redirect URI that differs from the registered one is refused, unless only a local URI's port differs.